Prompt caching comes first in a reasonable starting order for a high-volume agent on Claude Platform: enable it on tool definitions from the start. Tool search, which loads definitions on demand, follows at 10 or more tools or when baseline context usage becomes noticeable. Context editing, which trims old tool results, is added once individual conversations run long enough that early results become irrelevant. Last, consider programmatic tool calling, which runs calls as one script, if repetitive chains of small tool calls appear.